Grace, an operations engineer, wants to test a change to Claude's GitHub access from her terminal before writing any automation. Claude should be able to write to `acme/api` and to the `acme-labs/*` entry, and only read `acme/docs`.

A curl call to Update Bundle Repositories, an endpoint of the beta Claude Tag API, does it. It replaces the repositories that a Bundle grants Claude write access (`repositories`) or read-only access (`read_only_repositories`) to. She sets `BUNDLE_ID` to the Bundle's identifier, which starts with `capp_`, and `ANTHROPIC_API_KEY` to her key:

```bash
curl https://api.anthropic.com/v1/organizations/claude_tag/bundles/$BUNDLE_ID/repositories \
    -H 'Content-Type: application/json' \
    -H 'anthropic-version: 2026-10-21' \
    -H 'anthropic-beta: experimental-claude-tag-2026-10-21' \
    -H "Authorization: Bearer $ANTHROPIC_API_KEY" \
    -d '{
          "read_only_repositories": [
            "acme/docs"
          ],
          "repositories": [
            "acme/api",
            "acme-labs/*"
          ]
        }'
```

Both lists are whole replacements, so existing entries that Grace omits from them are dropped, even in a test run.